Getting past the first batch of results depends on which Compliance API list you are reading. Chat lists and the Activity Feed move through results with `first_id`/`last_id` cursors. The lists of claude.ai projects and of a project's attachments don't follow that scheme, so a Claude Enterprise export that covers both kinds of data needs two paging routines. For projects and attachments, take the opaque token from the previous response's `next_page` field and supply it as the query parameter named `page`, repeating until `has_more` is `false`.